`user_system_prompt` is an attribute on the `claude_code.llm_request` span in Claude Code's OpenTelemetry traces (beta). It contains only the system prompt text you provide through the `systemPrompt` SDK option or the `--system-prompt` and `--append-system-prompt` flags. Claude Code emits it once per session rather than per request. It requires `OTEL_LOG_USER_PROMPTS` together with detailed beta tracing (`ENABLE_BETA_TRACING_DETAILED=1` and `BETA_TRACING_ENDPOINT`), which is for debugging only and needs organization allowlisting in interactive CLI sessions but not in Agent SDK or `-p` sessions. The attribute isn't part of the stable span schema and is truncated at the content limit, 60 KB by default.